**My roster vanished after I disabled the advisor**

*I sent this `multiagent` value to a Claude Managed Agents agent to turn off its advisor:*

```json
{"type": "multiagent_20261001", "advisor": {"type": "disabled"}}
```

*Now its `agents` list is gone. The agent was on the `coordinator` type. What happened?*

You changed the type, and in Managed Agents (beta) a change of type replaces the whole `multiagent` block. The old `agents` list was dropped, and since your block didn't set `subagents` or `workflows`, both took their defaults, which are on. That update suits only agents already on `multiagent_20261001`. For a `coordinator` agent, the way to remove the advisor (the model the primary thread consults) is to resend the `coordinator` block without the advisor entry in `agents`, or `"multiagent": null` if it was the only entry.